Jedify's Context Graph is the structure into which the Jedify plugin for Claude connects an organization's metrics, entities, business rules, terminology and source systems. The plugin's Claude marketplace listing says the graph exists so that AI agents "can reason, answer, and act with the right business meaning." It adds that this happens without users needing to know where the underlying data lives.